**Why does one of our deployments say "Credentials rejected" in Auto mode instantly, while the other hangs and then says "Authentication failed"? New Manual Code sessions work in both.**

Both can be the same underlying failure. In Claude Desktop on third-party (3P), the LLM gateway or the provider behind it may answer requests for the provider's Auto mode review with a `401`, and what Code displays depends on how users authenticate:

* With a static API key, Code shows `Credentials rejected` right away.
* Where users sign in through an identity provider, the session can retry for a few minutes first, and Code then shows `Authentication failed`.

Neither message mentions Auto mode. New Code sessions working in **Manual** mode is the clue that the review requests are being rejected.